**Code review: "Simplify memory by dropping the hook"**

*Project:* the company-briefing demo from the Agent SDK workshop (Claude Agent SDK, Python).

*Proposed change:*

```python
mcp_servers["memory"] = make_memory_server()
allowed_tools.extend(["mcp__memory__save_memory", "mcp__memory__list_memories"])
hooks = None
```

The author argues that the agent already has a `list_memories` tool, so the hook is redundant.

**Comment 1: requesting changes.** This moves context injection onto a tool. In the Claude Agent SDK, tools are meant for capabilities that the agent needs. Context injection belongs to hooks, along with guardrails, audit logging and blocking dangerous operations. Without the hook, saved preferences reach the conversation only if the model chooses to call `list_memories`. Please restore:

```python
hooks = {"UserPromptSubmit": [memory_hook]}
```

**Comment 2: the event name.** Hooks attach to fixed lifecycle events rather than to moments that we define. `Stop`, `PostToolUse`, `PreToolUse` and `UserPromptSubmit` are among them, and there are others. `UserPromptSubmit` fits here because it fires each time a user message is about to go to the model. The hook's return value names the event:

```python
return {
    "hookSpecificOutput": {
        "hookEventName": "UserPromptSubmit",
        "additionalContext": "MEMORIES FROM PREVIOUS SESSIONS:\n- [preferences] User prefers bullet points...",
    }
}
```

**Comment 3: keep the two shapes distinct.** In the demo's `memory.py`, the tool code is built from the `@tool` decorator and an MCP server. The hook code is written differently: it is an async function that must have a specific signature, and it is wrapped in `HookMatcher`. When restoring the hook, follow that existing function instead of copying the `@tool` pattern.

The two lines that register the memory server and allow its tools can stay as they are.